The ap-processor skill in Anthropic's Small Business plugin warns Claude against auto-paying a recurring bill. According to the skill, recurrence reveals the account code and says nothing about whether this month's amount is right. Claude is told to code the bill automatically, include it in the payment proposal, and flag any change in amount. In the skill's example, an insurance bill moved from USD 1,410 to USD 1,690, up 20%, and the skill notes that the owner may have agreed to that but often did not.